A small team keeps a scratch server of self-hosted Claude Managed Agents for prototyping a recipe-planning assistant. Nobody switched on anything in the configuration, yet the server offers session safety reviews, and the team lead wants that option gone from this machine.

The setting `risk_detection.serve` decides whether the server offers risk detection, the feature that reviews agent sessions and flags risky ones. Its default is on whenever the server is able to run the feature, which explains why it showed up unprompted. The value `false` turns it off:

```
risk_detection:
  serve: false
```

The matching environment variable is `CMA_RISK_DETECTION__SERVE`. On Docker Compose and Kubernetes, the value goes in the settings file, not in the variable. The lead then applies the change.